**Q: If I leave `max_items` off `anthropic_beta_telemetry_destinations`, I get every destination back, right? And what else can I pass in?**

That's right. In the Anthropic Terraform provider's `anthropic_beta_telemetry_destinations` data source, `max_items` is the maximum number of items to fetch, and all items are fetched when it is unset or 0. It is one of three optional arguments. The second, `betas`, is a list of strings sent in the `anthropic-beta` header in addition to the provider's own `betas`. The third, `workspace_ids`, is a list of strings that limits the result to destinations covering at least one of the given workspaces.

```hcl
data "anthropic_beta_telemetry_destinations" "some" {
  max_items = 10
}
```